An internal evaluation dashboard has a Stop button for bulk test runs on Claude. The button flips the run to "finished" as soon as it is clicked, yet no results are ready to display.

Each run is a Message Batch, a set of requests that the Message Batches API handles asynchronously, and its cancellation passes through two states. Immediately after the cancel call, `processing_status` is `canceling`. The canceled batch later ends up as `ended`, the same status a normally completed batch reaches. The dashboard should therefore reuse its ordinary completion polling. In the Python SDK:

```python
import time
import anthropic

client = anthropic.Anthropic()
batch_id = "msgbatch_01HkcTjaV5uDC8jWR4ZsDV8d"

client.messages.batches.cancel(batch_id)
while True:
    message_batch = client.messages.batches.retrieve(batch_id)
    if message_batch.processing_status == "ended":
        break
    time.sleep(60)
```

Once the loop exits, cancellation is finalized and the run can be marked finished.